About 750k words or about 555k words: either figure can describe what 1M tokens holds, depending on the Claude model. The larger number applies to models that predate Claude Opus 4.7, such as Claude Opus 4.5. The smaller number, equal to roughly 2.5M Unicode characters, applies to the current tokenizer. A words-per-token estimate made on an older model therefore overstates how much text fits once a workload moves to that tokenizer, which Claude Opus 4.7 introduced.